**We create `wag` credentials from Go and PHP services. Are the field names spelled the same across SDKs?**

They differ, down to the capitalization of "URL". A `wag` credential sets up workload authorization grants, the request-only Claude Managed Agents beta that lets an agent call an MCP server as itself. Its fields are spelled as follows:

| API field | Java | PHP | C# | Go |
|---|---|---|---|---|
| `mcp_server_url` | `mcpServerUrl` | `mcpServerURL` | `McpServerUrl` | `MCPServerURL` |
| `aud_tenant` | `audTenant` | `audTenant` | `AudTenant` | `AudTenant` |
| `scope` | `scope` | `scope` | `Scope` | `Scope` |

Your Go code uses `MCPServerURL`, `AudTenant`, and `Scope`, while your PHP code uses `mcpServerURL`, `audTenant`, and `scope`.